`thinking` and `redacted_thinking` blocks already in a conversation become invalid if you change `system` or `tools` on a Claude model with preserved thinking. This matters when you start a new message thread (beta) to apply such a change. Sending the old blocks can return a "bound to a different conversation" 400 error. Omit them from the create request and from any later replay. The model then replies without access to that earlier reasoning.